**Avoiding buffer errors in multimodal agents (Claude Agent SDK, Python)**

Buffer errors with images and documents can be approached by sending less data or by allowing more. On the first route, ask whether a description or a smaller thumbnail would serve in place of the full image. On the second, match the limit to the workload: 10MB suits typical multimodal work, large document processing calls for more, and any buffer errors seen in operation are a signal to adjust the value. These Claude Cookbook recommendations concern the `max_buffer_size` option of `ClaudeAgentOptions` in the Claude Agent SDK for Python, where 10MB is written `10 * 1024 * 1024`.